**How does my MCP App view find out at runtime which sites Claude is letting it iframe?**

Read the host capabilities in the view's script. In an MCP App running in Claude, a view is one rendered instance of the app's UI, and the origins that Claude allowed it to embed are available from this expression:

```js
app.getHostCapabilities()?.sandbox?.csp?.frameDomains
```

Timing matters: read the value after `app.connect()` resolves. What comes back is Claude's report of the allowed origins, which can differ from the `_meta.ui.csp.frameDomains` list that your server declared. The list may also be empty or missing, so write the script to handle both cases.